A data engineer at a streaming music service is designing a warehouse table for daily Claude Code usage and needs to decide which columns describe a row and which hold measurements.

The Claude Code Analytics API, served at `/v1/organizations/usage_report/claude_code`, labels every record with seven dimensions, the fields that say what the metrics describe. `date` is an RFC 3339 timestamp in UTC. `actor` is the user or API key behind the activity, and `organization_id` is the organization's UUID. The other four are `customer_type`, `terminal_type`, `subscription_type` and `is_remote`.

The dimension part of a record looks like this:

```json
{
  "date": "2025-09-08T00:00:00Z",
  "actor": {"type": "user_actor", "email_address": "developer@example.com"},
  "organization_id": "dc9f6c26-b22c-4831-8d01-0446bada88f1",
  "customer_type": "api",
  "terminal_type": "vscode",
  "subscription_type": null,
  "is_remote": false
}
```

Because each record stands for one combination of these values, the table should keep all seven as descriptive columns rather than date and person alone.